CodeRabbit uses Claude for five functions in its code review platform, as listed in Anthropic's case study. It provides real-time code reviews with contextual feedback during development, and clear summaries that explain complex code changes. It produces impact assessments that help teams grasp architectural implications. It detects errors and bugs early and suggests improvements. Finally, CodeRabbit offers unified quality assurance that combines security tools with linting, the automated checking of programming style and errors.